The data team at a weather-forecasting service has written a small program that sits in a container, asks the agent server for jobs, and runs the commands it receives. The developer's first idea is to hand it the same secret that the web application uses.

In self-hosted Claude Managed Agents, a program like this is a worker, either an `ant beta:worker` command or an SDK worker. Workers that poll the server hold an environment key. It authenticates one environment's work queue and that environment's sessions. The admin CLI, `cma-server-admin`, creates environments and their environment keys.

The agent's `bash` tool is a real shell with the worker process's permissions and network access, and the worker doesn't isolate it. A worker that you start yourself belongs in a disposable container or VM that holds nothing you need to protect.